Opaque cursors give the Claude Code Analytics API stable pagination over large result sets. A cursor is a token taken from the `next_page` field of the previous response. The follow-up request sends it in the `page` parameter and repeats the same `starting_at` date as the first request.

```bash
curl "https://api.anthropic.com/v1/organizations/usage_report/claude_code?starting_at=2025-09-08&page=page_MjAyNS0wNS0xNFQwMDowMDowMFo=" \
  -H "anthropic-version: 2026-10-21" \
  -H "x-api-key: $ANTHROPIC_ADMIN_KEY"
```